**Q: Should I go to Anthropic to get ZDR or HIPAA readiness set up for our Amazon Bedrock usage? It's their model, after all.**

Look to Bedrock instead. On Amazon Bedrock, the cloud provider is the data processor, not Anthropic. Controls equivalent to Anthropic's zero data retention (ZDR, no storage of prompts and responses at rest after the response is returned, except where needed to comply with law or combat misuse) or HIPAA readiness are covered in Bedrock's own data retention and compliance policies.

Don't confuse Bedrock with Claude Platform on AWS. On Claude Platform on AWS, Anthropic is the data processor, the first-party Claude API retention policy applies, ZDR is available on request, and HIPAA readiness is available subject to its documented requirements.